An eligible end customer's traffic runs in your ZDR workspace on Claude Platform, or in your ZDR-enabled AWS account on Amazon Bedrock, with a user profile ID on each request. Does the profile behind that ID get zero data retention (ZDR) too? It doesn't. Sending the ID on ZDR traffic doesn't extend ZDR to the profile. What ZDR leaves uncovered when you offer it to end customers is the user profile itself.